Out of the box, a Claude account is not needed to tag Claude in a Slack channel: every person in the workspace can do it. People from another company can too, in a Slack Connect channel where Claude Tag answers, which is worth knowing before leaving the default in place. On Team and Enterprise plans, this behavior comes from Claude Tag's `Who can tag Claude` setting when it stays on its default, `Anyone in your connected Slack workspaces`.